The vendor-agreement-review skill in Anthropic's commercial-legal plugin always applies severity against the team's own playbook, kept in `~/.claude/plugins/config/claude-for-legal/commercial-legal/CLAUDE.md`. Severity here means the Critical, High, Medium or Low rating given to a deviation. If a contract term doesn't map cleanly to a playbook position, Claude is told to ask the user which bucket it belongs in and to offer to record the answer in that same file.